User intents, a local state store, role/token policy and SDK delegates/events are four concerns that an iOS Zoom Meeting SDK app spreads across separate stages, as the partner-built Zoom plugin for Claude describes it. Role/token policy goes with the Backend Sign Service, and the local state store goes with the Meeting Coordinator. User intents sit with the iOS UI, and delegates and events sit with the Meeting SDK. These pairings appear in the reference flow of the plugin's iOS architecture guide, in the anthropics/knowledge-work-plugins repository.